Hand-writing a schema for shell commands and labelling the result `"bash"` yields a user-defined tool in the Claude API, one that misses the behavior Anthropic built in. The genuine tool needs no schema from the developer: its input format is part of the model, it cannot be changed, and `input_schema` is left out of the request. What selects it is a declaration with exactly two fields, `{"type": "bash_20250124", "name": "bash"}`, which names the Anthropic-defined bash tool.